**Q: I figured it's safest to subscribe to share frames as soon as my app joins the Zoom meeting, so I'm ready whenever someone presents. Good plan?**

That ordering is one the Windows screen share capture guide in the partner-built Zoom plugin for Claude (anthropics/knowledge-work-plugins) warns against. It says to subscribe to share raw data after sharing starts, not before. It also lists "No share data" as a common pitfall and advises making sure someone is actually sharing before subscribing. The guide's Zoom Meeting SDK example follows this by starting capture when its listener receives the `Sharing_Other_Share_Begin` status, and its `startShareCapture()` function returns without subscribing when no sharing user is found.